A warehouse assistant on the Claude API has a stock-lookup tool, and its developer plans to raise the eval score by improving that tool. She assumes the score reflects how well lookups work, though she has never tested the assumption.

The test is to confirm that the mechanism is wired. A mechanism is whatever the score is supposed to depend on: a tool, a memory store or an instruction file. The check has two halves:

1. Disable the mechanism, run the eval, and confirm that the score drops.
2. Enable it, and confirm in the transcripts that it actually engages.

Here that means running without the stock-lookup tool, then restoring it and reading transcripts for real calls to it. If the score barely moves either way, the eval isn't measuring the lever she plans to pull, and it cannot show whether her tool changes help.